**From what point is a Security posture attestation's end date counted, and am I forced to have one?**

It is counted from the save. When someone saves an attestation (their recorded statement about a control) on the Security posture page in claude.ai, the attestation receives an end date 90 days after that save.

An end date is optional. The person saving can choose to save without one, and the attestation then has none. Such an attestation can still end in other ways. Someone can clear or change it. On an automatic or information-only control, it ends when the current value changes, and an accepted risk on some automatic controls ends when the check passes.